Before a demand letter is drafted in Anthropic's litigation-legal plugin (from the claude-for-legal repository), its context, strategy, leverage and privilege filters are recorded in a file called `intake.md`. That file is the output of an adaptive intake, which is the first step of the plugin's demand-letter workflow and precedes the drafting step. The command that runs the intake and writes the file takes a title as its argument:

```
/litigation-legal:demand-intake [title]
```